Two founders of an online yoga studio disagree about their app. Priya wants full Zoom webinars to appear inside it, while Tom wants a video session screen designed entirely by their own team.

Their two ideas lead to different skills in the partner-built Zoom plugin for Claude, which lives in Anthropic's knowledge-work-plugins repository. The Query Routing Playbook, a reference file of the plugin's `zoom-general` routing skill, sends a query about embedding full Zoom meetings or webinars to `zoom-meeting-sdk`, because that skill handles "Meeting runtime integration". A query about building a custom video session experience goes to `zoom-video-sdk`, the "Custom media UX runtime".

Priya's plan therefore maps to `zoom-meeting-sdk` and Tom's to `zoom-video-sdk`. Both are primary runtime/API skills, and the playbook's sequencing selects one primary skill, so the founders' choice shapes the chain.